**Q: A colleague told me the subpoena-triage skill in Anthropic's litigation-legal plugin will write our objections letter, ready to send to the issuing party. Is that right?**

No, drafting the final objections letter is one of the things the skill explicitly does not do. What it produces is an objections framework: a table in the triage file listing each objection with its legal basis, what it applies to and its strength, and every row requires `[SME VERIFY]` before being asserted in writing. The letter itself is drafted by the user together with outside counsel. The skill file in the claude-for-legal repository mentions a dedicated objections-draft skill, but only as a future item.